**`attachments` slots in the eval report**

The `attachments` slots belong to the full `report.html` viewer in the `/claude-api build-eval` workflow, which evaluates a Claude-powered app. Filling them makes a case's artifacts render in the Transcripts tab. Artifacts include input PDFs or images, generated HTML, SVG or plots, and files the model wrote. With the lite report, the artifact paths are named in the handover message instead. Either step happens before the reviewer is asked to approve the grading.